`transparency_log_leaf_index` gets its value at the moment an Access Transparency event is appended to the organization's transparency log (beta). A leaf is the event's entry in that log, made of a schema-version byte and canonical JSON of a fixed set of event fields. The index is not among those fields, even though the Compliance API Activity Feed serves it on the event.